Working out which stage an agent-written workflow has just entered in Claude Managed Agents (beta) takes a lookup, because a phase event holds an ID and not the phase's name:

```json
{"type": "workflow_run.phase_started", "id": "sevt_...", "workflow_run_id": "wrun_...", "workflow_run_phase_id": "wrph_...", "processed_at": "..."}
```

Search the `phases` array from the run's `workflow_run.created` event for an entry whose `id` equals the `wrph_` value. Your code should cope with finding nothing, since the API doesn't promise that the ID is listed there. The field to match on is `workflow_run_phase_id`.